**My Claude coding agent keeps writing little Python scripts nobody asked for while it works. Something's broken, right?**

Probably not. Claude's latest models, such as Claude 4.6 and later, might sometimes create new files for testing and iteration, particularly when they work with code. Claude treats these files, especially Python scripts, as a "temporary scratchpad": it tries things out in them before saving its final output.

The habit can help you. Working through temporary files can improve outcomes, particularly in agentic coding use cases. If the clutter is what bothers you, you can leave the scratchpad behavior alone and add an instruction to your prompt telling Claude to remove any temporary files, scripts, or helper files at the end of the task.